If the API's output content filter cuts off a streaming response early, before Claude has finished thinking or begun any text or tool call, Claude Code tries the request exactly once more. The re-send stays within the retry budget, Claude Code's allowance of automatic retries. A second response that the filter also stops produces the error "Output blocked by content filtering policy".